**From a fixed hour to `Expiration`, and two related settings**

A fixed 1 hour used to be the cache lifetime for the Bedrock credentials that Claude Code obtains from `awsCredentialExport`; they now stay cached until their `Expiration`. Link badges matched by regular expression can be placed in the footer row through `footerLinksRegexes`, in either user or managed settings. Session titles follow the conversation's language unless the `language` setting pins one. All three changes were released in Claude Code 2.1.176.